`pincode_updated` is the Zoom CoBrowse SDK event whose PIN an agent should use to join a customer's session. An integration listens for it on the session object:

```js
session.on("pincode_updated")
```

According to the Zoom plugin's cobrowse-sdk troubleshooting guide, the PIN delivered by this event should be treated as the authoritative support PIN for agent entry. The guide gives this as the fix for UIs that show a second PIN from the backend or session record.